**`disabledBuiltinTools` and `skipWebFetchPreflight` in the saved bootstrap record**

`disabledBuiltinTools` is one of the keys whose content Claude Desktop can keep between launches from a bootstrap server's last applied response. (A bootstrap server is an organization-hosted endpoint that returns per-user configuration.) The device's record can hold the tools and rules that this key blocks, and the app uses the saved list if the device's own configuration doesn't set the key. The record can also hold `skipWebFetchPreflight` set to `true`, along with some restrictions from a response that is waiting for a restart.